**Questions and answers: what the new Claude API usage tiers meant for existing organizations**

Anthropic changed the usage tiers of the Claude API on June 26, 2026. A usage tier is the level an organization sits in, which sets its rate limits, the caps on how much it can use the API over time. These answers cover how the change affected organizations already using the API.

*What are the tiers called after the change?*
There are three of them: Start, Build, and Scale. Anthropic described the result as "fewer tiers to keep track of."

*Did an organization's tier go up?*
For most, yes. Anthropic said that most organizations would move to a higher tier. Its wording was "most," so a move upward was not promised to every organization.

*Could the reorganization have reduced anyone's limits?*
Anthropic said it would not. In its words, "nobody ends up with lower limits than before." That statement covers all organizations, including any that did not move to a higher tier.

*Was there anything to request, migrate or switch on?*
No action was required. Anthropic told API customers, "You don't need to do anything."

*Where can an organization find out which tier it landed in?*
The Claude Console shows both the organization's tier and its current limits, so a team can look there to see whether it is in Start, Build, or Scale.